**Q: I'm new to this. How does the speed-to-lead skill in Anthropic's Small Business plugin categorize the inquiries that come in?**

Each inbound inquiry goes into one of four categories, which the skill calls buckets, and each bucket comes with an action:

- **Hot**: route to a human now. The inquiry fits the owner's profile and shows urgency.
- **Qualified**: reply and book. It fits the profile with no time pressure.
- **Unclear**: reply with one question. There is not enough information to sort it.
- **Out of scope**: reply honestly and refer on. It is the wrong service, outside the area, too small, or something the owner does not do.

The sorting is done against the owner's qualification criteria, which the skill stores in its `qualification.md` reference file.